**List, Add and Remove Telemetry Destination Workspaces (Claude beta API)**

Three endpoints in the Claude beta API manage the workspace list of a telemetry destination, which is an OpenTelemetry destination registered for an organization. List Telemetry Destination Workspaces returns the workspaces on that list, newest entry first. Add a Telemetry Destination Workspace puts one workspace on the list, and Remove a Telemetry Destination Workspace takes one off. The add and remove calls share a path and differ only in method.

```
GET    /v1/organizations/telemetry_destinations/{destination_id}/workspaces
POST   /v1/organizations/telemetry_destinations/{destination_id}/workspaces/{workspace_id}
DELETE /v1/organizations/telemetry_destinations/{destination_id}/workspaces/{workspace_id}
```